Eight is the most memory stores that a single Claude Managed Agents session can attach, and a self-hosted environment, where tools execute on your infrastructure, keeps that cap. No special self-hosted syntax exists. As for a cloud session, you list each store when creating the session, as an object of the form `{"type": "memory_store", "memory_store_id": ..., "access": ...}` inside `resources`. A Python, TypeScript or Go SDK worker is needed to mount them. Self-hosted memory stores aren't available on Claude Models on Google Cloud (Anthropic managed) or Claude Platform on AWS.